While testing a seller-facing assistant late on a Friday, a QA analyst named Dolores wonders what stops the model from looking things up round after round and never replying to the merchant who asked the question.

The reference agents in the GitHub repository anthropics/commerce-agents have a limit for this. A turn consists of rounds in which the model calls tools, and the setting `max_tool_iterations` in `commerce_common/config.py` caps how many such rounds there can be. Once `max_tool_iterations` rounds have run, the runtime forces a round without tools, so the model cannot request another lookup in that round. The limit is enforced by the runtime rather than by wording in the prompt. To check the behaviour, Dolores can look up the value in `commerce_common/config.py` and write a test whose request would need more rounds than that.